Curious whether detailed instructions or a described goal works better, a geneticist sends both prompts to Claude in one conversation. That test is flawed, because Claude can see the first list when it writes the second.

An exercise in the Claude Academy course AI Fluency for Scientists (beta) sets up a cleaner comparison. He starts a new chat for the steps prompt, which spells out the method, and a second new chat for the outcome prompt, which states the goal and what success looks like. In each one, if memory is on, he turns it off for that chat only before sending the first message; the Help Center explains how. Then he compares the lists: how many items appear on both, and what Claude considered the second time that the steps left no room for.